"Draft a reply to the latest email about the vendor contract" and "Schedule a 30-minute sync with the design team next week" both alter something in Microsoft 365, so Claude can carry them out only when write actions are available; with a work or school account, administrators control those. Reading and searching continue to work when write actions are absent. A separate condition covers SharePoint documents and Teams discussions: a personal Microsoft account can't reach them, and a work or school account is needed. Both conditions belong to the Microsoft 365 connector in Claude.